Museum audio-guide scripts covering an entire wing take a long time to generate. Since the team opted into a beta that spreads one turn across several requests, some scripts end early with a stop value that their code has never seen, and it publishes them as finished.

The value is `server_timeout`. The Claude Messages API returns this `stop_reason` when it ended the request at or before its server timeout. Only requests that enable Resumable Messages, which are in beta, can get it, which is why it appeared after the change.

Such a response must be treated as truncated, because `content` holds only the complete blocks. The team adds a case in Python so the script is held back:

```python
if response.stop_reason == "server_timeout":
    print("Script is incomplete")
```

If `stop_details.resumption` has the type `available`, the turn can be resumed with the token in that object.